**The clock is already running when the pause reaches you**

By the time a client reads a paused Claude API response with `"stop_reason": "tool_use"` from programmatic tool calling, part of its time is gone. The limit of roughly 4 minutes counts from the call made by the script in code execution, so a timer started on receipt overestimates what is left. Plan to return the tool result in less than about 4 minutes, and do not use the response's `expires_at` as the cutoff. A late result means the script sees its pending call raise `TimeoutError`.